Six steps carry a question through a function that runs in the developer's application and back to an answer, using Claude with the Anthropic Python SDK:

1. Call `client.messages.create` with `tools` and `messages`.
2. Select the content block whose `type` is `"tool_use"`.
3. Run the tool.
4. Add the assistant content and the `tool_result` to `messages`.
5. Call `client.messages.create` again with the same tools.
6. Read the block whose `type` is `"text"`.

This sequence is the client tool round trip. Its last two steps in code:

```python
followup = client.messages.create(
    model="claude-opus-5-6",
    max_tokens=1024,
    tools=tools,
    tool_choice={"type": "auto", "disable_parallel_tool_use": True},
    messages=messages,
)
final_text = next(block for block in followup.content if block.type == "text")
print(final_text.text)
```